`authorize_url` is the entry your back end redirects to in Step 1 of Sign in with Claude (Claude Platform, beta). In the Python example, `authorization_request()` returns it in a dict together with `state`, `nonce` and `code_verifier`, three random values created anew for each click. The URL is `https://auth.claude.com/oauth/authorize` followed by a query string. Save the values with the user's browser session, then reply to the click with a 302.

```python
request = authorization_request()  # on each click, store it in the user's session
redirect_to = request["authorize_url"]  # answer the click with a 302 to this URL
```